`claims.sub` is where an Anthropic federation rule records the exact subject it accepts from a Google identity token during Workload Identity Federation (WIF) to the Claude API. Enter the Google service account's complete numeric unique ID, with no digits dropped:

```json
"claims": {
  "sub": "104892101234567890123",
  "email": "inference-worker@my-project.iam.gserviceaccount.com"
}
```

Never substitute `subject_prefix` for Google tokens. Google's subject value has no stable prefix, and a prefix ending in `*` would admit arbitrary service accounts from every Google Cloud project, any of which could obtain a federated Anthropic token.